Given one sprint to improve her company's search agent, Amara has to decide whether automatic cleanup of old tool output is enough or whether to add persistent notes as well. She wants numbers.

Anthropic reported some on September 29, 2025, for two features of the Claude Developer Platform. Context editing clears stale tool calls and results when a conversation approaches token limits, and the memory tool lets Claude store information in files outside the context window. Anthropic tested them on an internal evaluation set for agentic search, made up of complex, multi-step tasks.

Context editing alone delivered a 29% improvement. Combining the memory tool with context editing improved performance by 39% over baseline. Both figures come from Anthropic's own internal evaluation, and they show the larger gain when the two features were used together.